Rafael, a QA analyst, presses `Ctrl+O` in Claude Code expecting to reach focus view as he used to. After an update, the shortcut only flips between two views of the conversation, and focus view never appears.

The change arrived in Claude Code 2.1.110, released April 15, 2026. That release limited `Ctrl+O` to toggling between the normal transcript and the verbose transcript, which is the detailed one. Focus view was split off and given its own new command:

```
/focus
```

From that version, Rafael had two separate controls. `Ctrl+O` was the key for seeing more or less transcript detail while he traced a failing test, and typing `/focus` toggled focus view on or off separately.